A reader of a legal briefing needs to know what was left unchecked. For that reason Claude is instructed to call out, prominently, any sources that were unavailable when it prepared the brief. The rule is not limited to one kind of report: it holds for daily briefs, topic briefs and incident briefs alike, as a general note in the `/brief` skill of the legal plugin in Anthropic's knowledge-work-plugins repository.